**The certificate option decides whether setup runs**

The certificate option of a Claude Enterprise MCP tunnel install determines whether setup runs at all. When the option is your own server certificate, setup doesn't run. Installs made with `kubectl apply` require that option, so setup doesn't run on them either. Check the option before following steps to run setup again or to run it with a new setup token. For research preview tunnels, those repair steps apply only on release 3.0.0 or later.